# Asset Framing in the `k12-lesson-differentiation` Skill

`k12-lesson-differentiation` is one of four agent skills in Anthropic's `anthropics/k12-teacher-skills` GitHub repository, which holds the skills included with Claude for Teachers. It adapts an existing lesson into three tiered versions: below, at and above proficiency level. Its output contract, a file of hard requirements for the content of the documents, includes a rule called "asset framing" that governs the below-tier student documents.

The rule has two parts. Language that a student reads must not signal reduced expectations. Scaffolds, meaning supports such as an organizer, an annotation frame or a sentence support, appear as natural task design and are not announced as supports.

Several prohibitions follow from this. Claude is told not to label tasks by their level of support, as in "Task 1 (Scaffolded) / Task 2 (Guided) / Task 3 (Independent)". The contract's reason is that a student who sees these labels knows they are on the easier version. Tasks are numbered, and the numbers carry no scaffold-level label.

Wording that offers help as a fallback is also ruled out. "Use this if you need it" and "Here is a sentence starter" both fail, because each one names the support as a crutch.

The broadest prohibition covers any header, label or aside that distinguishes scaffolded tasks from unscaffolded ones. The support itself stays on the worksheet. The organizer, annotation frame or sentence support simply appears as part of the task layout, with nothing marking that task as different from the others.